**Our authorization server's certificate comes from a company CA. Which MCP tunnel proxy setting applies in Claude Enterprise, and could I break the other routes?**

The answer depends on where that certificate authority (CA) lives. If you added it to the proxy's image, treat it like a public CA:

```yaml
upstream:
  tls:
    include_system_cas: true
```

For any other private CA on an `https://` route, set `upstream.tls.ca_file` to a bundle that holds the CA and is mounted in the proxy's container. Leave in place any CA that the bundle already has.

You could break other routes, because they all share these settings. Reuse an existing `upstream` key and keep what your other servers need. The settings go under `gateway.config` in chart values, or in `config/mcp-proxy.yaml` on Docker Compose.